Anything at claude.ai/design that can't be moved into Claude has to be saved another way before the standalone Claude Design site closes on December 14, 2026. Anthropic gave the method in a changelog entry published December 1, 2026: ahead of the closing date, the owner downloads the item as a ZIP.